# Compatibility Card: Models, File Types and Platforms for the Claude Files API

The Files API stores an uploaded file and lets Messages requests refer to it by `file_id`. Whether a planned integration works depends on three separate checks.

## 1. Is the model supported?

Supported models include:

- `claude-fable-5-2`
- `claude-mythos-5-2`
- `claude-opus-5-6`
- `claude-sonnet-5-6`
- `claude-haiku-5-5`

Earlier models such as `claude-haiku-4-5-20251001`, `claude-sonnet-4-6` and `claude-opus-4-5-20251101` are supported too. These names are a selection and not the full list.

## 2. Does that model accept this type of file?

Referencing a `file_id` in a Messages request works on every model that supports the file's type. For images the answer is simple, since all current Claude models support them. For PDFs, and for other file types handled through the code execution tool, model support is stated with each of those features and should be confirmed there.

## 3. Is the platform covered?

| Platform | Files API status |
| --- | --- |
| Claude API | Stable |
| Claude Platform on AWS | Stable |
| Claude Models on Google Cloud (Anthropic managed) | Stable |
| Microsoft Foundry (hosted on Anthropic) | Stable |

## Example

A team wants to analyze stored PNG screenshots with `claude-sonnet-5-6` on Claude Platform on AWS. The model is supported, images work on all current models, and the feature is stable on that platform. One AWS detail remains for setup: IAM controls access to workspaces there, and an IAM policy can name the workspace holding the screenshots to grant or deny access to it.